Early calls succeed and later ones fail in the 45-minute GitHub Actions job that a museum audio-guide company uses to rewrite exhibit scripts through the Claude API. The job fetches GitHub's token once, at the start.

The pattern follows from how Workload Identity Federation (WIF) renews access. The Anthropic SDK exchanges GitHub's OIDC identity token for a short-lived Anthropic access token, whose lifetime this company's federation rule sets with `"token_lifetime_seconds": 600`. On each refresh, the SDK rereads the file named by `ANTHROPIC_IDENTITY_TOKEN_FILE`. A GitHub token expires roughly 5 minutes after issuance, so the file written at the start has gone stale by then.

Any job that outlasts the Anthropic token's lifetime should keep the file current by rerunning the fetch periodically, or by wrapping it in a background loop:

```bash
curl -sS -H "Authorization: Bearer $ACTIONS_ID_TOKEN_REQUEST_TOKEN" \
  "$ACTIONS_ID_TOKEN_REQUEST_URL&audience=https://api.anthropic.com" \
  | jq -r .value > "$ANTHROPIC_IDENTITY_TOKEN_FILE"
```